**Work on What Matters**

"Work on What Matters" is Jamf's internal campaign for AI adoption, run alongside its Claude Enterprise rollout. Its vocabulary is chosen with intent. Melissa Dunham, Jamf's Senior Director of Information Technology, explained: "We deliberately avoid words like 'efficiency' and 'optimize,' which feel corporate and cold, in favor of language like 'focus on what only you can do' and 'reclaim your time.'"